An older Claude apps gateway that refuses to boot over a Claude Desktop setting may be running into a past restriction on the `desktop` block of its `gateway.yaml` policies. With Claude Code earlier than v2.1.232 on the gateway, only 11 fixed feature-gate keys were allowed there, `disableAutoUpdates` and `chatTabEnabled` being two of them, and anything else was turned away at boot. Releases before v2.1.227 were narrower: they refused two more keys, namely `chatAdvancedFileAnalysisEnabled` and `chatTabEnabled`.